Three values of the Claude API's `stop_reason` field, which records why generation ended, describe where the text stopped. `end_turn` means that Claude completed its response naturally. `stop_sequence` means that generation ran into a custom stop sequence. `max_tokens` means that the output reached the request's `max_tokens` limit, and the remedy is to raise that limit or to use streaming.